A developer asks the organization owner for a way to pull Claude for Government usage numbers into a dashboard, and the owner has never set this up.

What the developer needs is the Analytics API, which is in beta and off by default. The owner turns it on in the organization admin portal:

1. Go to **Settings > Config**, expand **Analytics API** under **Admin Console**, turn on its switch, and click **Save changes**.
2. Create an admin API key with **Usage and cost reports** selected.

The developer's code then sends that key with each request.

One condition can block the first step. If **Analytics API** is marked **Locked by your tenant**, the organization owner can't change it, because only a tenant administrator can. In that case the owner asks the tenant administrator to change the setting.